Diego, a freelance web developer, removed Claude Code from his laptop before handing it to a relative. To be sure, he typed `claude` in a terminal, and the program started anyway.

Claude Code has no single removal procedure. The steps depend on the method used to install it: the native installer, Homebrew, WinGet, a Linux package manager (apt, dnf, or apk), or npm. Diego had originally used npm, so his removal command was the matching one:

```bash
npm uninstall -g @anthropic-ai/claude-code
```

When `claude` still runs after the correct uninstall steps, there are two likely causes. One is a second installation on the same machine. The other is a leftover shell alias from an older installer. Diego's next job is to check for a conflicting installation or alias, find it, and remove it.